An attorney who keeps separate files for each engagement starts a license check and is asked which one it is for. Her in-house friend has never seen that question.

In the `oss-review` skill of Anthropic's `ip-legal` plugin, Claude checks `## Matter workspaces` in the practice-level CLAUDE.md. If `Enabled` is `✗`, the default for in-house users, practice-level context is used. If workspaces are enabled and no matter is active, Claude asks: "Which matter is this for? Run `/ip-legal:matter-workspace switch <slug>` or say `practice-level`."

With an active matter, the skill loads that matter's `matter.md` for matter-specific context and overrides, and writes outputs to:

```
~/.claude/plugins/config/claude-for-legal/ip-legal/matters/<matter-slug>/
```

It never reads another matter's files unless `Cross-matter context` is `on`.